After answering a Safety Case under the Enterprise Frontier Safeguards beta, a team can verify receipt by checking how the case closed. An answer sent through the Safety Cases API closes it immediately, whereas a team that wrote a response file should investigate if the case remains open a day later. Follow-up questions from Anthropic arrive as a Safety Notice or through your Anthropic account team. The sign that Anthropic read a valid response and closed the case is the close reason `responded`.